One or two sentences of Recommended Objectives end each meeting's entry in a rep's weekly briefing. Above them sit This Week's News (only when notable news turned up), 2–3 Top Signals This Week, 2–3 bullets for each person under Attendee Profiles, and a 4–5 bullet Company Snapshot. The entry begins with its attendees and a meeting type such as Discovery, QBR, Renewal or Expansion, marked as inferred where it was. This is the per-meeting template defined by weekly-prep-brief in the Common Room plugin.